**Q: I'm new to Synthflow. If I want to take a call transfer off one of my voice agents using the connector, do I have to delete it?**

There is a separate tool for detaching. In Synthflow, a call transfer is one kind of action for an AI voice agent, alongside SMS, bookings, custom API calls and data extraction. The Synthflow connector in the Claude marketplace includes these action tools:

- `create_action`
- `delete_action`
- `attach_action_to_agent`
- `detach_action_from_agent`

The first pair creates and deletes an action, while the second pair connects an action to an agent and disconnects it. Taking a transfer off an agent matches `detach_action_from_agent`. Deleting it is `delete_action`, and the listing says destructive actions like deletions are clearly marked and confirmed.